**Q: We'd be running Claude for Manufacturing mostly off nightly CSVs. Say one of those jobs quietly dies and nobody notices for a while. My understanding is the plugin warns you up front instead of burying it. Have I got that right?**

Yes. The README for Anthropic's Claude for Manufacturing plugin puts it as "Freshness is a headline." Its own example is an export that stopped running three weeks ago: in that situation you are told at the top of the output, not in a footnote. The rule matters for a setup like yours because the plugin treats scheduled exports as its designed path, not a fallback, and a folder of CSVs runs eleven of its twelve skills with no connector.